Attaching a file after a Managed Agents session has opened involves two nested builders in the Anthropic Java SDK. The inner one describes the uploaded file by its ID, and the outer one turns that description into an add request. Send the outer object together with `session.id()`, and the response is a resource with an identifier of its own that looks like `"sesrsc_01ABC..."`. The inner class is `BetaManagedAgentsFileResourceParams`, the outer class is `ResourceAddParams`, and the call is `client.beta().sessions().resources().add(...)`.

```java
var inner = BetaManagedAgentsFileResourceParams.builder()
    .fileId(file.id())
    .build();

var outer = ResourceAddParams.builder()
    .betaManagedAgentsFileResourceParams(inner)
    .build();

var resource = client.beta().sessions().resources().add(session.id(), outer);
```